The local-daemon model of Claude Science, in which the software runs on a local host, is the design that makes it deployable where a SaaS product would not be, according to Anthropic's adoption roadmap. The claim concerns groups working with NIH-controlled data, patient-level data, or sponsor IP that cannot leave the lab's machines. The roadmap attaches a warning: quality, IT security and data privacy should review the install footprint, the network allowlist and the compute-dispatch targets before the first scientist points it at a controlled-data folder.